A tool input streamed eagerly from the Claude API can survive the TypeScript SDK's tolerant JSON parser while lacking a field or holding a value of the wrong type. To keep such input away from your handler, describe it with a Zod schema and define the tool through `betaZodTool`. The SDK's beta tool runner then checks the input first and never calls `run()` on input that fails.

```typescript
import { betaZodTool } from "@anthropic-ai/sdk/helpers/beta/zod";
import { z } from "zod";

const getWeather = betaZodTool({
  name: "get_weather",
  description: "Get current weather for a location",
  inputSchema: z.object({
    location: z.string().describe("City and state, e.g., San Francisco, CA"),
  }),
  // not called when location is missing or is not a string
  run: async ({ location }) => `72°F and sunny in ${location}`,
});
```